**Which identifier goes in the URL when fetching a project document**

To retrieve a project document through the Compliance API of the Claude API, a caller puts the document's own tagged ID at the end of the URL. A value like `claude_proj_doc_abc123` produces this request line:

```
GET /v1/compliance/apps/projects/documents/claude_proj_doc_abc123
```

The word `projects` is followed directly by `documents`, with no project identifier between them. The single string that varies in this route is the path parameter called `document_id`.